**Do I need to rewrite my prompt with "respond only in JSON" once I add a schema? Claude Agent SDK.**

The prompt can stay as it is. With structured outputs, the Claude Agent SDK feature that returns JSON validated against a schema you define, the SDK handles schema adherence automatically. You don't need prompt instructions to get the right shape.

Prompt edits remain useful for tuning what goes inside the fields. Suppose your schema has list fields such as `positive_signals` and `risk_signals`, and you want terse entries. Adding a line like "Keep each signal under 10 words" to the prompt asks for that, while the schema continues to govern the structure.